Experimental extensions are the incubation stage for optional additions to the Model Context Protocol (MCP). They let Working Groups and Interest Groups prototype ideas and collaborate on extension concepts before or alongside a SEP, the formal proposal made in the main MCP repository. An Experimental extension has two possible homes. It can sit under `specification/experimental/` inside an existing `ext-` repository, or it can have a repository of its own with the `experimental-ext-` prefix, such as `experimental-ext-interceptors`. In a repository with that prefix, all of the content is Experimental.